**What's the exact URL for listening to a single thread in Managed Agents? I keep mixing up where "events" goes.**

For a thread, the word `events` isn't in the path at all. Claude Managed Agents (beta) has two stream endpoints:

```
GET /v1/sessions/{id}/events/stream            session level
GET /v1/sessions/{sid}/threads/{tid}/stream    one thread
```

The `/events/stream` suffix belongs to the session level only. Combining the two into `/threads/{tid}/events/stream` gives a path that does not exist, and a wrong path returns a 404.

Both real endpoints accept the `event_deltas[]` query parameter, which turns on live previews of assistant text for that connection. Send the managed-agents beta header with thread requests too, since the thread endpoints are beta-gated and return 404 without it even when the path is right.